While reviewing the Vertex client in the `anthropic` Ruby gem, a cloud engineer spots code that lifts the model name out of the request body and puts it in the URL. He knows the repository's CLAUDE.md forbids rewriting or second-guessing a caller's request, and he wonders whether he has found a violation. He has not. The Bedrock and Vertex clients in `anthropics/anthropic-sdk-ruby` adjust the request in a method named `adapt_request`, and CLAUDE.md classes that work as protocol translation. Moving `model` into the URL, and moving `anthropic_version` and `anthropic_beta` into the body, counts as mapping rather than rewriting. The rule he remembered targets validating, hoisting, merging, reordering or dropping parts of what the caller built, and the translation in `adapt_request` falls outside it.